A game studio localizes its role-playing title by submitting whole chapters of dialogue in bulk on Claude Sonnet 5. Some requests were configured to allow more than 128,000 tokens of output so that a chapter would come back in one piece.

Those settings have to change before the job moves to Claude Sonnet 5.6, where batch requests must be limited to 128,000 output tokens. The developer lowers `max_tokens` on the oversized requests, as in this fragment, and divides the longest chapters across several requests:

```json
{
  "model": "claude-sonnet-5-6",
  "max_tokens": 128000
}
```

This step applies to code migrating from Claude Sonnet 5.5, Sonnet 5, Sonnet 4.6 or Claude Haiku 5.5. It isn't listed for migrations from Claude Sonnet 4.5, Sonnet 4 or Claude Haiku 4.5.